A developer using Claude Code in VS Code through a third-party provider, or without having Anthropic credentials, should not expect a submitted bug report to arrive at Anthropic: no data is sent in either case. There is no need to find this out afterward, because the warning appears before any text is typed. It is shown in the extension's report dialog, the one opened by **Report a problem** in the command menu or by the `/bug` and `/feedback` commands.